**Q: What precautions should I take before letting Claude browse with the Browser Toolset Quickstart from anthropics/claude-quickstarts?**

Keep it away from your everyday browser. The quickstart's README warns that the pages the model visits affect what it does next, and it tells you to run the quickstart against a throwaway browser profile inside a sandbox with egress controls, meaning limits on outbound network traffic. Before you point the quickstart at anything else, read "Running a browser toolset safely". That guidance is in `browser-toolset.md` in the Anthropic SDK repositories: `anthropics/anthropic-sdk-python` for Python and `anthropics/anthropic-sdk-typescript` for TypeScript.